Launch Radar, a Claude Managed Agent template in anthropics/claude-for-legal, treats tracker tickets as untrusted input. A product manager can put arbitrary text in a title, description or comment, and an attacker can file a ticket. The triage routes on a ticket's content and does not vouch for the ticket. For this reason the template uses three-tier isolation: `tracker-reader` is the first tier, `risk-classifier` and the orchestrator form the second, and `memo-writer` is the third.